**Stopping an agent that keeps going**

Hugo runs a nightly agent that tidies product listings for an online furniture shop. One morning he finds a run still working hours later, and he searches the options for a way to say "stop after thirty minutes".

The Claude Agent SDK has no top-level session timeout, which is a known limitation to plan around when hosting it. The control it offers is a limit on turns. Setting `maxTurns` in TypeScript or `max_turns` in Python bounds how many turns the agent takes before stopping.

Hugo's job is written in Python, so he sets `max_turns` to a number that covers a normal night's work. The setting counts turns and not minutes, so it bounds how many steps the agent takes without fixing how long the run lasts on the clock.